The Fullstory connector for Claude lets users build segments, metrics and funnels in their own words. Claude discovers the user's pages, elements and events so that questions map to the actual product. It can also compute on demand, running counts, rates, trends, funnels, journeys, dashboards and friction breakdowns by device, browser, geography or user property.